# Claude Docs in Claude Code

Claude Docs is the artifact template for a document that other people will read and edit. Claude Code has no slash command for it. It arrives as a claude.ai connector, and you can confirm that it is connected by running `/mcp` and looking for the entry `claude.ai Claude Docs`.

With the connector in place, Claude routes writing requests by audience. A spec, a proposal, or a write-up of the plan you worked through in the session is meant for other people, so Claude puts it in Claude Docs instead of publishing an artifact page, the interactive web page that Claude Code otherwise publishes to claude.ai. Once the draft is ready, Claude replies with the doc's link. A prompt such as the following triggers this path:

```text
write this plan up as a doc for the team
```

Documents that belong in the codebase follow a different rule. A README stays a file. You can also override the routing for anything Claude would have placed in Claude Docs by naming a format, for example `.docx` or a Markdown file in the repository.

The `claude.ai Claude Docs` connector can be turned off by itself. Check one dependency before you do so: the Sheets template also relies on this connector, because Claude uses it to write the content of both Docs and Sheets. Anyone who uses Sheets from Claude Code should leave it on.

Using the Docs template also requires a session where artifacts are available. On Team and Enterprise plans, the template must be turned on for the organization, and on Enterprise plans with custom roles your role must include it.